**`anthropic_beta_claude_tag_slack_workspace` resource**

`anthropic_beta_claude_tag_slack_workspace`, in Anthropic's Terraform provider, manages the Claude Tag settings of a Slack workspace that is already set up, such as one that an organization owner connected. Claude Tag's API is in beta for Claude Enterprise organizations only. This configuration turns Claude on in every channel that doesn't set its own value, with a data source supplying the workspace's `id`:

```hcl
data "anthropic_beta_claude_tag_slack_workspace" "main" {
  find_one_by = {
    slack_workspace_id = "T01ABCD2EFG"
  }
}

resource "anthropic_beta_claude_tag_slack_workspace" "main" {
  id = data.anthropic_beta_claude_tag_slack_workspace.main.id

  settings = {
    enabled = true
  }
}
```